A platform engineer inherits several company-wide Compliance API keys that colleagues created over time from different divisions' Claude organizations. She wants one list, a way to retire the unused keys, and a new key for her own script.

The API keys page of Claude centralized management, at admin.claude.com, does all three. The feature is in beta on Enterprise plans, and the page is open to owners and admins of the parent organization, which represents the company. On it she can see, disable and delete parent-level Compliance API keys created from any child organization, meaning any individual Claude organization under the parent. She can also create parent-level keys directly from admin.claude.com, a control that centralized management adds. Divisions aren't cut off by the change, because child organizations can still create keys for their own organization.